# Redline: four sentences corrected in an internal wiki on the Compliance API

An editor went through a team's notes on the Compliance API session endpoints for Claude Enterprise organizations and marked these lines.

**Draft:** "Local session transcripts are always kept for 6 years."
**Correction:** Six years is only the default for local sessions, meaning those that run on users' machines. A finite custom conversation retention period replaces it when the organization sets one, and organizations with HIPAA readiness enabled have a 30-day period.

**Draft:** "With HIPAA readiness on, Claude in Chrome local sessions are available for 30 days."
**Correction:** They are not captured in the first place while HIPAA readiness is enabled for the organization. The same holds while zero data retention (ZDR) is in effect for those sessions.

**Draft:** "Claude in Chrome data is whatever has `product_surface` `claude_in_chrome`."
**Correction:** Claude in Chrome is a browser extension for talking to Claude in a side panel, and that value covers one of three kinds of conversation. It labels local sessions, which come from the classic side panel or from scheduled shortcuts (saved prompts that run on a schedule) on the user's machine. A side panel conversation that ran as a Cowork session in the cloud is a remote session labeled `cowork_remote`. One that ran as a chat in the unified Claude experience comes from the chat endpoints. An organization can have more than one kind, so export all three.

**Draft:** "In remote transcripts, a `user` message without `delivery` is human-written."
**Correction:** The `delivery` object describes how a Claude Tag message arrived, and its absence settles nothing. Such a message may be an app's post made through a person's Slack account, or an answer from Claude in that person's own session.